`kubectl create secret generic` makes the new Kubernetes Secret for a replacement connect token on a Helm install of a Claude Enterprise MCP tunnel, when you store the token yourself. The token goes under the key `connect-token`.

```bash
(
  printf 'Connect token: '; read -rs TOKEN; echo
  [ -n "$TOKEN" ] && printf %s "$TOKEN" |
    kubectl -n mcp-tunnel create secret generic "tunnel-connect-$(date +%Y%m%d%H%M)" \
      --from-file=connect-token=/dev/stdin
)
```

On success, `kubectl` prints the new Secret's name. If your install has another name, use it in place of `mcp-tunnel`.